**When an approved custom tool may run (Managed Agents, Rust)**

Approving a paused custom tool call, a call your code executes, doesn't yet start it in a Claude Managed Agents session (beta). After sending `user_tool_confirmation` for a call whose permission was `Ask`, a Rust client parks the allowed call in a `HashMap` keyed by call ID. The go-ahead is the server repeating the decision back, with a matching `tool_use_id` and `result` set to `Allow`. That echo is the `UserToolConfirmation` event. `approved` is the map, and `run` is your closure that executes the tool and sends its result.

```rust
use anthropic::types::beta::sessions::events::{
    BetaManagedAgentsStreamSessionEvents as Event,
    BetaManagedAgentsUserToolConfirmationResult as Decision,
};

if let Event::UserToolConfirmation(echo) = event {
    if let (Some(call), Decision::Allow) = (approved.remove(&echo.tool_use_id), echo.result) {
        run(&call.id, &call.name, &call.input).await?;
    }
}
```